Seven days, 90 days, and "since the last run" are the three default lookback periods behind the weekly growth brief in Anthropic's Small Business plugin. The 7-day window applies to the pulse of growth performance, the 90-day window applies to customer reviews, and the span since the previous run applies to the saved watchlist of competitors. The skill that sets these defaults is `marketing-monday`.